A board-game publisher's rules assistant prunes its own notes as it works. The designer wants one worker pool where pruned notes really go away and another where the stored archive never loses an entry.

For self-hosted Claude Managed Agents (beta), the `EnvironmentWorker` option `memory_sync_deletions` makes that choice. It is `memorySyncDeletions` in TypeScript and `MemorySyncDeletions` in Go. The option governs whether a memory file the agent deletes locally is removed from the memory store as well. Uploads and downloads carry on regardless of its value.

The first pool keeps the default, `"enabled"` (Go: `environments.MemorySyncDeletionsEnabled`). The memory is deleted from the store once a later sync confirms that the file is still missing. The archive pool sets `"disabled"` (Go: `environments.MemorySyncDeletionsDisabled`), under which the worker never deletes anything from the store. An `ant` CLI worker always stays on the default.